With config files written and the CA certificate uploaded, a developer making a tabletop-game rules helper wants to bring everything up and see whether the link to her private server works. She is following the Docker Compose quickstart for MCP tunnels, which are in research preview on Claude Platform. One command starts the stack, and two log filters check its halves, the `mcp-proxy` container and the `cloudflared` container. On macOS or Linux:

```bash
docker compose up -d
docker compose logs mcp-proxy | grep "route configured"
docker compose logs cloudflared | grep "Registered tunnel connection"
```

Her teammate on Windows runs the same sequence in PowerShell, where `Select-String` takes the place of `grep`:

```powershell
docker compose up -d
docker compose logs mcp-proxy | Select-String "route configured"
docker compose logs cloudflared | Select-String "Registered tunnel connection"
```

The first filter shows configured routes, and the second shows registered tunnel connections.